`inference.model_id_prefix` has two defaults on a self-hosted Claude Managed Agents server, and `inference.api` determines which one holds. With `invoke_model`, the default Amazon Bedrock API, the prefix is `us.anthropic.`. With `inference.api: messages`, it is `anthropic.`. The prefix is the text that the server puts in front of each model ID. It applies to the `bedrock` provider only, and its environment variable is `CMA_INFERENCE__MODEL_ID_PREFIX`.